A general contractor has large client payments arriving at uneven times while supplier bills and wages come steadily. He wants to know which weeks of the next quarter will be thin, and his spreadsheet is always out of date.

For this, the Claude Small Business plugin offers cash-flow-snapshot, one of its skills (instruction sets for specific tasks). It reads cash, invoices, bills and incoming settlements, then builds a 30/60/90-day forecast with the tight weeks flagged. The default sources are Gusto, Intuit QuickBooks, MYOB, NetSuite, PayPal, Ramp, Shopify, Square, Stripe, Xero and Zoho Books.

The plugin requires a Pro, Max, Ultra, Team or Enterprise plan and can be added from Customize, then Plugins, in Claude on the web or desktop. With his accounts connected, he can write "forecast my cash for the next 90 days," and Claude picks the skill that fits the description.